**Q: My manager wants a number before we start. How many seconds will we save by optimizing our Claude API calls?**

No reliable figure exists in advance. For a given latency lever on the Claude API you can predict the direction of the effect, for example that sending fewer uncached input tokens lowers the time to the first token. The size of the effect is another matter. The seconds depend on the model, the workload, traffic load, time of day and the network.

What you can offer up front is a relative sizing, labeling each candidate change as largest, medium or small. Actual seconds come from timing the change on your own workload, and that measured result is the number to bring back to your manager.